Maximum control over a Claude-based agent comes from building its parts directly. A team that wants this writes the agent loop, meaning the repeated cycle through which the agent does its work, and keeps tools and infrastructure in its own hands. Of the three ways to build with Claude, the one that fits this team is the Messages API rather than the Claude Agent SDK or Claude Managed Agents.